**Didn't the aircraft software company OBDS accept most of Bito's suggestions as written?**

Not most of them. On-Board Data Systems (OBDS), which develops aircraft software, accepted 22% of Bito's suggestions without modification, according to Anthropic's case study on Bito. The same account reports that in its first month developing aircraft software with Bito, the OBDS engineering teams found 473 issues across 136,500 lines of reviewed code. Bito builds its developer agents on Claude, and the case study offered OBDS as its example of Bito's use in mission-critical applications.